**Building a code-review bot on Claude Managed Agents. Which call hands an existing session the repo, plus a style guide document?**

Both go through AddResource, part of the session resources API in Claude Managed Agents (beta). A session resource is something attached to a session, and this endpoint takes two types: `github_repository` for the repo and `file` for the style guide.

```
POST /v1/sessions/{session_id}/resources
anthropic-beta: managed-agents-2026-04-01
```

The request also needs the `anthropic-version` header and your API key. From Python or TypeScript, the method is `client.beta.sessions.resources.add`.

Check the environment type before you build on this. When the session's environment is self-hosted, both `file` and `github_repository` resources are rejected. Such environments accept only `memory_store` resources, and those attach when the session is created, not through AddResource.